**No per-edit fee for Claude's file editing tool**

*My finance lead assumes Anthropic bills each file edit Claude makes as a separate operation. Is that how the text editor tool works?*

It's priced in tokens. The text editor tool, which lets Claude view, create and edit files through the Claude API, follows the same pricing structure as the other tools you can give Claude. You pay the standard input and output token rates of the Claude model handling the request, and the tool adds a fixed number of input tokens on top of your base tokens. For `text_editor_20250728`, that addition is 974 tokens on Claude 4.7 and later models and Claude Mythos Preview, and 745 tokens on Claude 4.6 and earlier models.